While reading transcripts from a library-research agent, a developer spots a full disk path and a long link inside a message about a PDF that failed to save. His browser code had passed along whatever text the caught exception contained.

That code is a driver for the browser toolset, the beta class in the Anthropic Python and TypeScript SDKs through which Claude operates a browser. A driver reports an unsuccessful download as a `download_failed` state change with an `error` value. An exception's text can contain the file path or the URL, so copying it into `error` can expose both.

The driver should write `error` as a fixed phrase, such as "The download failed", with nothing taken from the exception. This matters even when the file policy's `expose_download_paths` (`exposeDownloadPaths` in TypeScript) is false, since that option governs the download's `path` in the state report.